**How to archive a Managed Agents session through the Claude API**

To archive a session in the Claude API's Managed Agents beta, take the session's ID, place it in the URL after `/v1/sessions/`, append `/archive`, and send the request as a POST. For the session `sesn_011CZkZAtmR3yMPDzynEDxu7`, the request line reads as follows:

```
POST /v1/sessions/sesn_011CZkZAtmR3yMPDzynEDxu7/archive
```

The ID fills the string path parameter named `session_id`. This operation is called Archive Session.